A wrapper function that forwards both a key and a token to the Claude API client works as long as no more than one has a value. In the Python SDK v2, `None` is not counted as a credential, and the TypeScript SDK v1 treats `null` and `undefined` likewise. Once two real values reach the constructor, or one `copy()`, `with_options()` or `withOptions()` call, Python raises `ValueError` and TypeScript throws `TypeError`. Cloud platform clients follow separate rules.

```python
Anthropic(api_key=None, auth_token=token)  # accepted
Anthropic(api_key=key, auth_token=token)   # ValueError
```